**One rule, different locations: moving a Claude Code rule between settings files**

The same rule text can cover different directories once it moves to another settings source. Take `Edit(/docs/**)`. In `.claude/settings.json`, `.claude/settings.local.json`, a CLI flag or a session rule, it points at `docs` in the session's primary working directory. In `~/.claude/settings.json` it points at `~/.claude/docs`. In a file loaded with `--settings <file>`, it points at `docs` in that file's own directory. Saving a rule through `/permissions` gives it the anchor of the chosen file. This shifting anchor belongs to Claude Code's single-slash `/path` pattern type.